An accounting software team has collected its skills in folders. Some folders are present in the sandbox where sessions run, and others sit in an S3 bucket. Kofi needs to make both sets available to one agent on Amazon Bedrock.

The optional `skills` field does this on the beta Create Agent endpoint of Claude Managed Agents (`POST /anthropic/v1/agents`). It lists at most 20 folders of skills. A `sandbox_path` entry names a folder in the session's sandbox, and an `s3_mount` entry names an S3 folder.

```json
"skills": [
  {"type": "sandbox_path", "path": "/opt/skills"},
  {
    "type": "s3_mount",
    "s3_uri": "s3://ledger-assets/skills/",
    "region": "us-east-1",
    "mount_path": "/mnt/skills"
  }
]
```

Both kinds require the session's agent to have the `read` tool enabled. The S3 kind also needs S3 folders and files turned on for the account and an AgentCore Runtime on platform version V2 whose image can mount S3 folders.